Logs from a coding assistant show an odd rhythm: in some sessions every turn gets a 400, then succeeds on retry. The retry handler removes the earlier reasoning from a temporary copy of the messages and sends that copy.

The 400 comes from Claude's preserved thinking. The Claude API's prefix check refused `thinking` blocks because the conversation before them had changed. The handler's strip was never recorded, so the next turn is rebuilt from the stored history, re-sends the refused blocks and fails again. This repeats on every turn for the rest of the conversation.

A strip after a 400 has to be deterministic and recorded. The developer should save the fact of the strip with the session, for example by persisting the stripped history, so that every later request leaves out the same blocks.